An organization on a Team or Enterprise plan may want to decide which desktop extensions its people can run in Claude Desktop, instead of leaving every extension in the registry open to them. Owners and Primary Owners on those two plans have a control for managing this access across the organization. It is called the desktop extension allowlist, a list of the extensions that the organization permits.